An SDK upgrade is the first step, not a follow-up, for one particular change to custom tools in Claude Managed Agents. When a worker on your own infrastructure (a self-hosted environment) serves a tool that you added yourself, update the SDK that this worker uses before giving the tool either of two settings. The settings that carry this requirement are `always_ask` and `auto`.